Only an ended dream can be archived in Claude Managed Agents, where dreams are research-preview jobs that reorganize agent memory. The request gets a 400 while the dream is still `running` or `pending`, so cancellation must come before it. For a `canceled`, `failed` or `completed` dream, the `archived_at` field is filled in and `status` keeps its value. A second request on the same dream has no further effect. The Python call is the dreams archive method:

```python
client.beta.dreams.archive(dream.id)
```